**Why newly published QuickDesign ads spend nothing on Meta**

Ads sent to Meta through the QuickDesign CLI start out inactive: budget stays unspent and delivery does not begin until the user goes into Meta Ads Manager and activates the campaign. Claude, when following the QuickDesign skill, is directed to always mention this after publishing, since the message is both a reassurance and a reminder of a manual step the user must take. The behavior is the safety model of `quickdesign meta publish`, which sets status=PAUSED on the campaign, the ad set and each ad it creates.